Running experiments on a shared workstation, a data engineer wants Claude's commands to stay confined even when one fails. Her workaround has been telling Claude in every prompt not to run anything outside the sandbox.

Claude Code has a setting for this: `sandbox.allowUnsandboxedCommands` set to `false`. Claude escapes the sandbox for a retry through the `dangerouslyDisableSandbox` parameter, and Claude Code ignores that parameter when the `false` in effect comes from user settings, `--settings`, or managed settings. By default the same holds when the value comes from a project or local settings file. While the sandbox is running, Claude's commands are then sandboxed unless they match a `sandbox.excludedCommands` entry, the list of commands that run outside it. She adds this to `~/.claude/settings.json`:

```json
{
  "sandbox": {
    "enabled": true,
    "allowUnsandboxedCommands": false
  }
}
```

If a project sets `true`, her user-level `false` overrides it on v2.1.285 or later.